**Our grant signing key may have leaked. What now?**

Act immediately: anyone holding the key can sign as any agent, and it keeps working until every authorization server drops it. For workload authorization grants (beta) on self-hosted Claude Managed Agents, there are two steps.

1. Right away, apply every leak rule that belongs to the issuer setup. Those rules refer to receivers, and your authorization servers count as receivers.
2. Have each authorization server revoke the tokens issued to your agents.

Revocation doesn't guarantee an instant end to access, because revoked tokens can continue to work until they expire.